**Q: First time doing ops work here. The old MCP tunnel marked "This is a beta tunnel" runs under Docker Compose, and I'm told to shut it off. What do I type, and where?**

There are two actions, and location matters for the first. Go to the old install's directory and run:

```bash
docker compose down
```

Confirm that you aren't in the `mcp-tunnel-3` directory. That one holds the new Claude Enterprise tunnel install, and a removal command that runs there acts on the new install. The second action is to remove the old install's renewal job from the host's schedule. Repeat both for each install of the old tunnel, and do this only after members have connected to the new connectors and the old ones are removed.